**Nine areas of organization management, and the API behind them**

Members, invites, and workspaces can be managed from the ant CLI or an Anthropic SDK, and so can API keys, service accounts, and rate limits. Organization info, workload identity federation, and customer-managed encryption keys complete the list of nine areas. All of them fall under the Admin API, which Anthropic brought to the CLI and SDKs as a beta on Aug 26, 2026.